**`inputRequests` in an MCP upload request to Claude**

The `inputRequests` field has no place in an upload request. In the experimental MCP File Uploads and Downloads extension (`io.modelcontextprotocol/files`), an upload request is the result a remote MCP server returns to Claude's first `tools/call` to ask for a file. Its `resultType` is `input_required`, and it carries `requestState` and upload targets in `_meta`. If the same result also asks for other input, Claude refuses it. A connector developer therefore leaves `inputRequests` out of that result.